Twelve days is what a developer at a tool-rental chain reads as the remaining life of the certificate on Claude's link to the reservations server. A colleague says there's plenty of time, since the date looked comfortable two months ago.

For a Claude Enterprise MCP tunnel with automatic renewal (the setup token or your own CA option), twelve days is a symptom. The daily renewal signs a new server certificate once 30 days or less remain, so while it works the expiry date stays about 30 days away or more. A closer date, or one already past, calls for troubleshooting a server certificate that expired or didn't renew.

The earlier reading proved nothing, because renewal had no reason to act yet. A distant date should prompt a second check, timed for when that same date is under 30 days away, to see whether it has moved.